**`apfs.util -t` in the macOS memory setup for Managed Agents**

`apfs.util -t` creates the `/mnt` link defined in `/etc/synthetic.conf` without a restart. It is the third command in preparing macOS for a self-hosted Claude Managed Agents worker that mounts memory stores (beta, Claude API):

```bash
sudo mkdir -p /System/Volumes/Data/mnt/memory && sudo chown "$USER" /System/Volumes/Data/mnt/memory
printf 'mnt\tSystem/Volumes/Data/mnt\n' | sudo tee -a /etc/synthetic.conf
sudo /System/Library/Filesystems/apfs.fs/Contents/Resources/apfs.util -t
ls -ld /mnt /mnt/memory
```

Replace `"$USER"` if the worker runs under another username, and run the `printf` line only once. The listing should show `/mnt -> System/Volumes/Data/mnt` and the worker's user owning `/mnt/memory`.